**Receiving Zoom webhooks: what's involved, and is there sample code in the Zoom plugin?**

The Zoom plugin's `build-zoom-rest-api-app` skill names three parts to setting up Zoom webhooks: CRC validation, signature verification and event handling. Sample code is in `examples/webhook-server.md`, an Express.js server that shows CRC validation and signature verification.

That skill is the Zoom REST API reference in the partner-built Zoom plugin, found in Anthropic's knowledge-work-plugins repository. Webhook setup is step 6 of its seven-step Quick Start Path, placed after handling rate limits and before troubleshooting. If you want to receive real-time events, the skill lists the same example server first and then cross-references `zoom-webhooks` for comprehensive webhook documentation.